**One delegated task, two event names**

`agent.thread_message_sent` and `agent.thread_message_received` take their direction from the thread whose stream carries them, not from the coordinator. In a Claude Managed Agents (beta) multiagent session, a single task that the coordinator delegates to a child thread looks like this:

| Stream | Event |
|---|---|
| Primary (session-level) | `agent.thread_message_sent` |
| The child's own | `agent.thread_message_received` |

On a child stream, therefore, `agent.thread_message_received` must not be read as "a subagent finished".